**`json.loads(keyword_json)` in the Pinecone RAG tutorial**

In the Claude Cookbook tutorial "Retrieval-augmented generation using Pinecone" (February 18, 2024, written in Python for claude-2.1), `json.loads(keyword_json)` parses the search keywords that Claude generated from a user's question. The variable `keyword_json` holds Claude's output as a JSON string with one property, `keywords`, whose value is a list of strings. Parsing it produces `data`, and reading `data["keywords"]` produces the Python list `keywords_list`, which the later search loop iterates over.

```python
import json

# Extract the keywords from the JSON
data = json.loads(keyword_json)
keywords_list = data["keywords"]
print(keywords_list)
```